Seeing the All activity view under Analytics in Claude is a reliable sign that you can also ask Claude questions about your organization's usage, because the tool for that, analytics chat, follows the analytics dashboard's permissions. Two conditions have to hold together. The organization must be on the Enterprise plan, and your account must have the permissions that the rest of the analytics dashboard requires.